**A colleague showed me the made-up Miller prep doc from Anthropic's Claude for Financial Advisors plugin, and I'm curious about the to-do list at the bottom. Where do those tasks come from, and is anything already settled?**

That list is the Action Items Draft, the final section of the fictional sample of `/pre-meeting` output. It is a checklist of follow-ups, and none of its boxes is ticked:

```markdown
- [ ] Rebalance decision — confirm in meeting
- [ ] Model partial Roth conversion; send summary
- [ ] Deliver 529 comparison
- [ ] Close umbrella policy review with quote decision
```

The tasks come from planning topics and open items raised earlier in the same document. Rebalancing, the Roth conversion and 529 funding appear under Planning Opportunities, while the umbrella quote and 529 options are listed as open. The rebalance decision is left to be confirmed in the meeting.